**A customer disconnected our app from their Claude account and now wants it back. Will they return as a different user?**

They'll have the same `sub`, the identifier in their ID token claims, because unlinking doesn't change it. What's new is the sign-in connection, the lasting link between your app and their Claude account. The old one can't be restored. The customer has to sign in with Claude and approve offline access, and that makes a new connection.

Nothing on Anthropic's side prevents this return, since unlinking doesn't block a user. When you have the opposite need and someone must stay out, block their `sub` in your own app. Signing in with Claude is currently a Beta Service.